**Q: Am I right that the Bonsai plugin for Claude can track prospective work too, and not just clients I've already signed?**

You are right. The Bonsai plugin has a deals feature that lets you track leads, set deal values and move deals through your pipeline stages, which are the steps a potential job passes through. The sample request in Bonsai's Claude marketplace listing is "Add a $12,000 deal for Acme," which records a deal along with its value. Bonsai says that with this feature you always know what work is coming and which leads need a follow-up.